Measuring how long a phase of a dynamic workflow run lasted in Claude Managed Agents (beta) requires connecting an end to the right start. Both phase events say which run and which phase they concern, through `workflow_run_id` and `workflow_run_phase_id`. Event order is an unreliable link, since a client should accept more than one open phase even though phases currently run one after another. The explicit link appears only on `workflow_run.phase_ended`, pointing back to the `workflow_run.phase_started` it concludes, and it is called `phase_started_id`.